**Q: One app in my sandbox takes ages to load, and another needs a key held down. Does Claude's computer use tool cover those, and are the durations in milliseconds?**

Both are covered, and the unit is seconds. The `computer_toolset_20260801` toolset has a member tool for each case.

`wait` takes a `duration` and pauses before the next action, which suits an application that is still loading. `hold_key` takes `text`, naming a key or combination, plus a `duration` for how long to keep it down. In both members the duration can go up to 300 seconds.

A five-second pause arrives like this:

```json
{
  "type": "tool_use",
  "id": "toolu_...",
  "name": "wait",
  "toolset_name": "computer",
  "input": { "duration": 5 }
}
```